Kwame tuned the `description` of his invoice-processing Agent Skill until all twenty of his test prompts behaved perfectly. The first week in real use, accountants phrased requests differently and the skill often failed to activate.

He had overfitted: by optimizing against every query he had, he produced a description suited to those exact phrasings and weak on new ones. The remedy is to divide the eval queries in two.

- **Train set, about 60%:** the queries he studies to identify failures and guide improvements.
- **Validation set, about 40%:** queries set aside and used only to check whether improvements generalize.

With twenty queries, Kwame would work from roughly twelve and hold back roughly eight. The held-back results tell him whether a revised description handles wording it was never shaped around.